**Finishing a partly written answer on a second model**

Picture `claude-opus-5-5` drafting several sections of a long document and then declining to go on. The application wants another model to complete the turn, and it wants the fallback credit for that retry. If the original request enabled Resumable Messages (beta on the Claude API), the value to send is the resumption token, which replaces the fallback credit token at the same credit. A tokenless restart on another model forfeits the credit, so the client should first check whether the refusal supplied a token.